Up to 1,000 bucket records fit on a single page if you ask for them with `?limit=`, and without it you receive 20. Ordering is newest first. For the following page, take `next_page` from the response and pass it as `?page=`. These rules govern the Admin API call that lists an organization's customer-owned storage buckets in the Enterprise Frontier Safeguards (EFS) beta, shown here at the largest page size:

```
GET /v1/organizations/external_storage?limit=1000
```